**Q: What does the output look like after I run `/customer-research`? I'd like to know what I'll be reading.**

The customer-research skill in Anthropic's customer-support plugin has Claude compile its results into a structured research brief. The template opens like this:

```
## Research: [Question/Topic]

### Answer
[Clear, direct answer to the question — lead with the bottom line]

**Confidence:** [High / Medium / Low]
[Explain what drives the confidence level]
```

Five more headings follow. Key Findings groups specific details under the place each came from. Context & Nuance holds caveats, edge cases and additional context that matters. Sources lists each name or link with what it contributed. The brief closes with Gaps & Unknowns and then Recommended Next Steps.